`anthropic.Anthropic()` creates the Python SDK client from which a basic MCP connector request is sent. The connector is in beta, so the call goes through `client.beta.messages.create` with a `betas` value. It defines one remote Model Context Protocol (MCP) server in `mcp_servers` and enables all of that server's tools for `claude-opus-5-6` through a matching toolset.

```python
client = anthropic.Anthropic()

response = client.beta.messages.create(
    model="claude-opus-5-6",
    max_tokens=1000,
    messages=[{"role": "user", "content": "What tools do you have available?"}],
    mcp_servers=[
        {
            "type": "url",
            "url": "https://example-server.modelcontextprotocol.io/sse",
            "name": "example-mcp",
            "authorization_token": "YOUR_TOKEN",
        }
    ],
    tools=[{"type": "mcp_toolset", "mcp_server_name": "example-mcp"}],
    betas=["mcp-client-2025-11-20"],
)
```